A new hire asks for their Claude Enterprise invitation to go to a different mailbox. The fix takes two Admin API calls: `DELETE /v1/organizations/invites/{invite_id}` withdraws the original, and `POST /v1/organizations/invites` creates its replacement. The same pair handles a change of role. Check the status first, since the withdrawal step succeeds only for an invite that is still `pending`.